A dim "Not run" row in Claude Code marks a tool call that was skipped because the check on it produced no usable answer. Versions before 2.1.296 (October 9, 2026) displayed the same situation as a red error. The check belongs to auto mode, and the new row was one of that release's improvements to it.